# Troubleshooting: Get Skill Returns HTTP 400 on the Claude API

**Symptom.** A request to the Claude API's Get Skill endpoint, `GET /v1/skills/{skill_id}`, fails with status 400. A working call would have returned the Skill object for the requested ID with status 200.

**Why the status alone is not enough.** Get Skill has two endpoint-specific error codes, and they share the same HTTP status:

- `claude_code_key_creator_not_member` (HTTP status 400)
- `organization_on_hold` (HTTP status 400)

A log line that records only "400" cannot tell these two apart.

**Where to find the code.** The specific code sits in the JSON response body, as the value of `error.details.error_code`. Repeat the standard request and extract that path, for instance with `jq`:

```bash
curl https://api.anthropic.com/v1/skills/$SKILL_ID \
    -H 'anthropic-version: 2026-10-21' \
    -H "Authorization: Bearer $ANTHROPIC_API_KEY" \
  | jq '.error.details.error_code'
```

If the output is `"organization_on_hold"` or `"claude_code_key_creator_not_member"`, you have hit one of the two conditions that Get Skill lists by name.

**When neither code appears.** Those two codes are not the full set of possible failures. Get Skill, like any method of the Claude API, can also return the API's general HTTP errors. In that case, drop the `jq` filter and inspect the whole response body together with the status, and compare your command with the one above: the `api.anthropic.com` host, the ID at the end of the path, and the API key sent as a Bearer token.